**When your domain needs its own expertise**

Anthropic's ready-made Agent Skills in the Claude API handle presentations, spreadsheets, Word documents, and PDFs. A team that wants Claude to have expertise specific to its own domain is not limited to that set, since developers can author Skills of their own. These are known as custom Skills. For worked examples showing how to build one, Anthropic points developers to the Agent Skills Cookbook.